**The Allowed organizations list**

The **Allowed organizations** row in the Enterprise Admin Console lists organizations whose accounts pass Claude Desktop's block on other accounts. It sits under **Desktop sign-in** in **Organization settings > Desktop 3P > Connection**. To add an organization, click **Edit list**, enter its ID on its own line below your own organization's ID, and click **Save**. If the block is currently off, save the list before turning the block on. On a device that has the `forceLoginOrgUUID` device management key, the key's value applies instead of this list.